**The blank stretch in the middle of the trace**

The team behind a meal-kit planning agent can see its own code in its observability platform, the system where it inspects traces. What happens on Anthropic's side, including the model requests and tools that the Claude API runs, shows up only as a gap.

API tracing fills that gap. It is the server-side part of Claude Platform's OpenTelemetry support. The Claude API sends OpenTelemetry spans, which are records of individual operations, to your observability platform for each model request and tool use that it runs.

Its counterpart is SDK tracing, in which the Anthropic SDK emits spans inside your application. With spans from both the SDK and the Claude API, OpenTelemetry on Claude Platform traces Messages API requests, tool uses and Managed Agents sessions.